`AnthropicInferenceAccess`, the inference-oriented managed IAM policy on Claude Platform on AWS, has a defined set of gaps. It leaves out file creation and deletion, skill management, user profile management, workspace mutation, encryption key management and telemetry destination management. It also omits every Claude Managed Agents write action, meaning create, update, archive, delete, process and rotate. A principal holding only this policy cannot do any of those things.